The User profiles page in the Claude Console lets an Admin in a platform's organization unlink a customer under linked billing (beta), the feature that has Anthropic bill a platform's customers directly. The customer gets no email when unlinked this way, so the platform should tell them itself. A platform can also unlink a customer from its back end, and in that case Anthropic usually emails the customer. Separately, the User Profiles API creates, lists, and updates customer profiles.